**Q: We run Claude Code on Bedrock with `ANTHROPIC_BEDROCK_BASE_URL` set. A teammate's notes say token counting ignores that variable. Still true?**

Those notes probably predate Claude Code 2.0.71. In that release, dated December 16, 2025, the `ANTHROPIC_BEDROCK_BASE_URL` environment variable became respected for two operations on Bedrock: token counting and inference profile listing. The change applied to Bedrock setups. If either operation appears to ignore the base URL you set in that variable, first confirm that the machine runs 2.0.71 or later:

```bash
claude --version
```